**Are secrets stripped out before sessions get reviewed?**

*A shell tool dumped environment variables, database password included, into one of our sessions. I assumed risk detection on self-hosted Claude Managed Agents would leave that part out.*

That assumption is wrong. A risk detection check sends the content of each session it reviews to your inference provider, and that content includes any credential that appears in a tool result. If a check reviews the session you describe, the database password in the tool output goes along with the rest of the session history.

Factor this in before you turn the feature on for agents whose tools can print secrets. Credential vaults are a related control: they keep credentials out of the agent's prompt and sandbox.